**Do I need a paid Team or Enterprise account to use Claude Design? I'm on the Free plan and assumed it was a business-only feature.**

No, Claude Design isn't limited to business accounts. It is available on six plans: Free, Pro, Max, Ultra, Team, and Enterprise, so your Free plan includes it. Keep in mind that Claude Design now lives in Claude itself. The separate standalone site, claude.ai/design, remains open only until December 14, 2026, whichever of those plans you use.